The plugin-structure skill, part of the plugin-dev plugin in Anthropic's claude-plugins-official repository, sets out four portability practices for Claude Code plugins. Authors should always refer to files through the `${CLAUDE_PLUGIN_ROOT}` environment variable and never hardcode paths. They should verify the plugin on macOS, Linux and Windows, document dependencies by listing the required tools and versions, and avoid system-specific features by writing portable bash and Python constructs. A portable command reference looks like this:

```json
{
  "command": "bash ${CLAUDE_PLUGIN_ROOT}/scripts/run.sh"
}
```